**Before we turn this on: my understanding is that Claude can't delete a file or create a production in Epiq Discover without a person signing off. Correct?**

Correct. The Epiq Discover listing in the Claude marketplace classes four of its eDiscovery tools as destructive, and each one requires human approval:

```
create_project
run_document_action
create_production
delete_file
```

The label covers more than deletion. Creating a project, running a document action and creating a production fall under the same approval requirement as removing a file. Separately from that approval, every call runs as the authenticated user, and results are scoped to that user's permissions.